**What you can read of Claude's reasoning**

The raw text of Claude's reasoning is never returned in readable form by the Messages API. A developer sees one of two things: a summary, or empty text. Either one arrives before the answer, in content blocks whose `type` is `"thinking"`, known as thinking blocks. The answer follows separately in a block whose `type` is `"text"`.